**Experienced with the Claude API, new to tool search. Is text inside `input_schema` searchable, and does that depend on whether I pick regex or BM25?**

Argument text is searchable, and the choice of variant makes no difference to the fields covered. Both `tool_search_tool_regex_20251119` and `tool_search_tool_bm25_20251119` search four things: tool names, tool descriptions, argument names and argument descriptions.

Take a `search_files` tool with an argument called `file_types`. That argument name is part of what gets searched, along with any description you give the argument, the tool's own description and the name `search_files`. The variants differ in how Claude phrases the search: Python regex patterns for one, natural language for the other. Both run on Claude 4.5 and later models.